An operations administrator's dashboard shows one cost per agent session, and she cannot tell which delegated subtask consumed the money. Claude Managed Agents (beta API) already meters at that level. Every session thread carries a typed cumulative `usage`, while `session.usage` is the whole-team total. Thread-level `usage` attributes spend per delegation rather than only per session, and it can be fed into production telemetry. The primary thread (`parent_thread_id is None`) is the orchestrator, and child threads are workers. Both levels report `usage.list_cost`, the server-computed token cost at public list rates, whose `amount` is an integer string in cents. In Python, with `BETAS` holding the beta flags:

```python
total = client.beta.sessions.retrieve(session_id, betas=BETAS).usage
for t in client.beta.sessions.threads.list(session_id, betas=BETAS):
    print(t.parent_thread_id, t.usage.output_tokens,
          float(t.usage.list_cost.amount) / 100)
```